**Coming from cron, I assume a scheduled Claude agent is fire-and-forget: no record of past runs, and deletion is the only off switch. Is that right?**

Both assumptions are wrong for Claude Managed Agents. The resource you're describing is a scheduled deployment, and its configuration is a set of deployment fields. It keeps a run history, which gives you a record of its past runs. It can also be paused, so you can stop it temporarily without deleting it.

If you want those deployment fields under version control, deployments are among the resources that the `ant` CLI's `ant apply` command (version 1.30.0 or later) creates and updates from files in your repository.